**I found a `claude_file_text_extracted` event, but it doesn't say which file. Am I missing a field?**

Nothing is missing. This Compliance API activity (from `GET /v1/compliance/activities`) records that text was extracted from a file that a user added, and that the file had a Microsoft Purview sensitivity label. The original file is not kept, so the record names no file. If the same file is also uploaded, that upload has its own separate record.

The label information sits in `purview_sensitivity_labels`, which takes one of four forms: Found, NotApplicable, Unreadable or NotChecked, with `type` values "found", "not_applicable", "unreadable" and "not_checked". Found means that the file's labels were read, and it is the form that holds the `labels` array.